A deal coordinator discovers that an outdated draft was shared with a bidder's team and removes their access to it in the data room. Some of that team work through Claude, and he asks how long the file might keep turning up for them.

The Claude marketplace listing for Intralinks DealCentre AI, the MCP server that connects Claude to DealCentre AI deals, says there is no delay. If a document's access is changed or revoked, that change is reflected immediately in what the tools can return. The listing explains that there is no separate copy or cache of permissions from which the connector could serve stale data. It also states that each tool call is scoped to the documents the authenticated user is permissioned to see in the platform.